Under HIPAA, covered healthcare providers in the United States must have a unique 10-digit identification number, called the National Provider Identifier or NPI. The Centers for Medicare & Medicaid Services (CMS) makes these records available through its NPPES NPI Registry API. Claude works with version 2.1 of that API programmatically by means of the NPI Registry connector.